**What an MCP tool sends back: the `content` field and its five item types**

When a language model invokes a tool exposed by a Model Context Protocol (MCP) server, the server answers with a tool result. Under MCP specification version 2026-07-28, that result can carry two kinds of material. Structured content is a JSON value placed in the `structuredContent` field. Unstructured content goes in the `content` field, which holds a list of items, and those items do not have to share a type.

Each item in `content` states what it is through its `type` value. Five are defined: `text`, `image`, `audio`, `resource_link` for a link to a resource, and `resource` for a resource embedded in the result.

A text item is the simplest, with the string in a field also named `text`:

```json
{
  "type": "text",
  "text": "Tool result text"
}
```

Image and audio items share one layout. The media is base64-encoded into `data`, and `mimeType` identifies its format:

```json
{
  "type": "image",
  "data": "base64-encoded-data",
  "mimeType": "image/png"
}
```

```json
{
  "type": "audio",
  "data": "base64-encoded-audio-data",
  "mimeType": "audio/wav"
}
```

Because one `content` list may mix types, a charting tool can return a text item that summarizes a trend next to an image item that holds the plotted PNG, both in a single result.

Any of the five item types may also include `annotations`, optional metadata about the item's audience, its priority and when it was modified. Tool results use the same annotation format as MCP resources and prompts. The image item above could, for instance, add `"annotations": {"audience": ["user"], "priority": 0.9}`.